**Decision guide: `:read` or `:read:admin` in Zoom's classic OAuth scopes**

Several Zoom products pair a `:read` scope with a `:read:admin` scope, and the relation between the two API lists varies by product. The details below come from `classic-scopes.md` in the Zoom plugin for Claude, kept in Anthropic's knowledge-work-plugins repository.

**If the app reads Zoom Phone SMS,** choose by whose messages it needs. `phone_sms:read` (your SMS information) and `phone_sms:read:admin` (all users') share all six APIs: Get user's SMS sessions, Get account's SMS sessions, List user's SMS sessions in descending order, Get SMS session details, Get SMS by message ID, and Sync SMS by session ID.

**If the app reads voicemail,** check whether it calls Get account voicemails, which `phone_voicemail:read:admin` lists and `phone_voicemail:read` does not. The two otherwise match: Get user's voicemails, Get voicemail details, Get user voicemail details from a call log, and Download a phone voicemail.

**If the app reads recordings,** compare carefully, because neither list contains the other. `recording:read` (your recordings) and `recording:read:admin` (all user recordings) both have Get a meeting transcript, List all recordings, Get meeting recording settings, List recording registrants and Get registration questions. Of the two, only `recording:read` lists Get meeting recordings and Get a meeting's archived files, and only `recording:read:admin` lists List archived files and Get archived file statistics.

**If the app reads QualityManagement data,** the file offers no API lists to compare. `qm_evaluations:read` and `qm_evaluations:read:admin` are both described as "Read evaluations", while `qm_interactions:read` and `qm_interactions:read:admin` are both described as "View interactions".